Someone who wants Claude's drafts to read like their own writing, and not like generic AI text, can find a plugin built for that goal in the Claude marketplace. That plugin is Idiolect, which is added to Claude from its marketplace page and which, by its listing's description, gets Claude to write in the user's real voice.